An engineering manager at a game studio is about to have her team update Claude Code, which they run in terminal sessions through Amazon Bedrock. She read that an experimental feature recently reached cloud providers, and she wants to know whether updating will switch it on for everyone.

Updating alone will not enable it. The feature is Code Mode, in which Claude combines related tool calls into one piece of JavaScript. According to Anthropic's changelog entry of November 23, 2026, "Code Mode is experimental and stays off until you turn it on." Version 2.1.331 or later is needed to use it, but it remains off by default. A developer on her team who wants to try it checks the requirements and then launches Claude Code with the environment variable set:

```
CLAUDE_CODE_EXPERIMENTAL_CODE_MODE=1 claude
```